Two questions bother a paralegal at a logistics company as he skims an inbound NDA: who pays the lawyers if there is a dispute, and which place's law would apply?

Both are on the checklist of the nda-review skill, part of the commercial-legal plugin in Anthropic's claude-for-legal repository. For attorneys' fees, the skill tells Claude to check for fee-shifting provisions and to determine whether they are mutual, one-sided, or prevailing-party. Claude then applies the team's playbook, the recorded positions kept in `~/.claude/plugins/config/claude-for-legal/commercial-legal/CLAUDE.md`. Governing law is checked against a specific entry in the same file: `Governing law and venue`, found under `## Playbook`. The skill defers to that file because it states no position of its own on any NDA term; it names the categories to check and leaves the thresholds to the team.